**Where exactly does per-message effort go in a Claude request, and which models have gotchas?**

Set `effort` inside the `output_config` of a system message, and send the beta `mid-conversation-output-config-2026-07-01`. Ten models support it: Claude Fable 5.2, Mythos 5.2, Fable 5.1, Mythos 5.1, Opus 5, Opus 5.6, Sonnet 5.6, Opus 5.5, Sonnet 5.5 and Haiku 5.5.

Watch Claude Sonnet 5.5 and Claude Haiku 5.5, which accept per-message `effort` only with thinking on. Claude Sonnet 5.5 answers with a 400 when the request uses `between_tools`, and Claude Haiku 5.5 answers with a 400 when thinking is `disabled`. Claude Platform on AWS, Amazon Bedrock and Microsoft Foundry each restrict the models or deployments further, so confirm the list for your platform.